The `creating-financial-models` skill in Anthropic's claude-cookbooks repository includes two scripts, which its `SKILL.md` lists as follows:

```markdown
- `dcf_model.py`: Complete DCF valuation engine
- `sensitivity_analysis.py`: Sensitivity testing framework
```

DCF means discounted cash flow. The two Python files correspond in subject to two of the skill's four core capabilities, DCF analysis and sensitivity analysis.